**Tearing down our Claude Managed Agents test on Kubernetes. A plain `helm uninstall` cleans up everything the chart started, right?**

No, and running it alone is unsafe with the `cma-sandboxes` chart for Claude Managed Agents (beta). `helm uninstall` deletes the chart's network policies but leaves the sessions' sandboxes running. Those sandboxes then run without the policies that restricted their network access.

Two things have to happen first: stop the dispatcher, which is the component that polls for work and starts a pod per session, and delete the sandboxes. Order matters, so follow the sequence in the Removal section of the install guide, which is in the `anthropics/anthropic-cli` GitHub repository.